**When a plugin's MCP URL isn't in the directory**

A Claude plugin can point at an MCP server URL that has no entry in the Claude directory, and that adds a setup step. The server must first be added from the plugin's page. On Team and Enterprise plans an Owner does this for the whole organization, after which each member connects using their own account. What gets added is a custom connector, and it's labeled as custom.